**`jitter` and `backoff` in retry loops**

`jitter` and `backoff` are the names that the CLAUDE.md of anthropics/anthropic-sdk-typescript gives for shaping retry delays. Delays are to be randomized with `jitter`, and capped with either `backoff` or `Math.min`. The rule appears under the common mistake "Retry loops that differ from the client." `backoff` is one of the hand-written primitives kept in `src/internal/utils/`.